# Reviewer comments on a proposal for an invoice-fetching agent

**Proposal.** Claude signs in to supplier websites, downloads invoices, then keys totals into a desktop accounting program. The author suggests the browser use tool (`browser_toolset_20260801`), hosted in Claude Managed Agents, with the quickstart driver as the runtime.

**Comment on hosting.** This part has to change. The browser use tool is not available in Claude Managed Agents. It works through the Messages API, with your application running the browser, and only on select models. The supported list varies by platform, so name the platform and model in the next draft.

**Comment on scope.** The supplier sites are webpage work, which suits browser use. The accounting program sits outside the browser. Controlling a full desktop is the job of the computer use tool, so that step needs it.

**Comment on cost.** If one request declares both tools, budget for both. The browser toolset's overhead accounts for the browser toolset alone. The computer use tool brings separate token costs, and the same holds for the bash tool, the text editor tool or any custom tool added later.

**Comment on the runtime.** The example under `browser-toolset` in `anthropics/claude-quickstarts` is a minimal Python and TypeScript driver that controls Chromium through the Chrome DevTools Protocol. It is worth reading, but it is not production code. The browser toolset class in the Python and TypeScript SDKs (beta) remains a sound base: it runs the loop and the checks you configure. Pair it with a partner's driver or one the team writes.